The file endpoints of the Claude Compliance API, `/v1/compliance/apps/chats/files/*`, accept three groups of IDs: those in a chat message's `files` array, project file IDs (including `claude_proj_file_...`), and the `claude_file_...` IDs found in a message's `generated_files` array. They reject the other generated form, `claude_gen_file_...`, with a 400 `invalid_request_error`:

```text
Invalid claude_file_id format: 'claude_gen_file_01TbR8wAcCeFhJkLnPqStUvX'
```